**Q: Writing my own worker for a Claude Managed Agents self-hosted sandbox. Can it just run every custom tool call it sees?**

No. Have it act on each call's permission outcome. Custom tool calls, which arrive as `agent.custom_tool_use` events for tools your own code runs, have a permission outcome, and a hand-written worker should act on it the way the SDK worker does.

For the SDK worker, `EnvironmentWorker` (Python, TypeScript and Go SDKs), this behavior is tied to the SDK version: it acts on the permission outcome of each custom tool call in the versions listed as supporting it. If you go with the SDK worker, confirm that your installed version is among those. Claude Managed Agents is in beta.